Post-deployment verification of the Claude Desktop app for Claude Cowork consists of three checks. After the installer has been pushed through an MDM tool or users have installed the app themselves, an administrator confirms that the VM (virtual machine) image downloads, that the app launches, and that the user authenticates through single sign-on (SSO).